To set Claude Tag options such as `model` or `instructions` for a Slack workspace in Terraform, check the resource name carefully. The right one is `anthropic_beta_claude_tag_slack_workspace`, part of the Claude Tag beta for Claude Enterprise organizations only. A similarly named resource in the same provider manages a Claude Platform workspace and has no connection to Slack or Claude Tag. That one is `anthropic_workspace`.